The value of `mail.host` has to agree with the certificate that the SMTP server presents to a self-hosted Claude Managed Agents server. If `mail.host` is `smtp.example.com`, the certificate must match `smtp.example.com`. The setting is required for email and accepts a hostname or an IP address without a port. Operators who run the Managed Agents server on Docker Compose should enter the full hostname there.